**Lookup table: which EFS role touches which S3 folder?**

Given a folder and an action, this table shows which of four Anthropic-assumed IAM roles can perform it in a customer-held Amazon S3 bucket for Enterprise Frontier Safeguards (EFS). Each name follows `anthropic-efs-${RoleDigest}-`, where RoleDigest is the CloudFormation stack's own 20-character value. Every folder listed also counts under `safeguards-data/`. The stack has seven roles in total.

| Role | Folders | Object actions |
|---|---|---|
| `read` | `slab/`, `media/`, `slab-manifest/` | `s3:GetObject`, `s3:GetObjectVersion`, `s3:ListBucket`, `s3:ListBucketVersions` |
| `maintenance` | `slab/`, `media/`, `slab-manifest/` | read, write and soft-delete (`s3:DeleteObject`) |
| `media-erasure` | `media/` | `s3:ListBucketVersions`, `s3:DeleteObjectVersion` |
| `verify` | `verify/` | write, read and delete test objects and their versions |

Use it to answer questions such as these:

- **Fetching an older version of a `slab-manifest/` object without any ability to change it:** this fits the read role, which decrypts with `kms:Decrypt` through S3 only.
- **Rewriting an object under `slab/`:** this fits the maintenance role. It has no `s3:DeleteObjectVersion` grant, so it never removes a version.
- **Permanently removing a version under `media/`:** this belongs to the media erasure role, which serves Anthropic's media purge and does nothing else.
- **Reading an inventory report under `inventory/`:** the maintenance role reads the reports. The verify role's read grant there covers only `manifest.json` and `manifest.checksum`.
- **Inspecting the bucket's configuration and policy:** both maintenance and verify can do so. The verify role serves "Test setup" and later checks.